Handing Rust code to the Rust compiler is the comparison Datadog's Sesh Nalla uses for a design in which compilation happens outside the LLM (large language model). In that design the agent's output is a precise description rather than arbitrary code, and the state machine that a normal CRUD app leaves implicit in its codebase becomes explicit. The system Nalla was describing is Temper, Datadog's kernel that verifies agent-written specifications and deploys what they describe.